Claude Sonnet 4.6 is the model Anthropic recommends starting with for most computer use clicking tasks, as the best balance of clicking accuracy, reasoning and cost. The May 13, 2026 guide "Best practices for computer and browser use with Claude" advises choosing Claude Opus 4.7 for stronger reasoning, particularly with high-resolution source images, and Claude Haiku 4.5 when latency is the priority. It adds that advanced workflows may benefit from an orchestrator + sub-agent pattern, in which a reasoning model plans and decides while Sonnet or Haiku executes the mechanical clicking.